**A crash that only happens during outages**

An on-call engineer notices that his team's telemetry code, part of a TypeScript Agent SDK service, throws an exception whenever an API call fails. The line at fault reads the reasoning-token count from every assistant message without a check.

The cause is in `Usage`, the token usage statistics type. Its `output_tokens_details` field, which breaks billed output down by category and holds `thinking_tokens`, is itself `null` on assistant messages that Claude Code synthesizes, such as API-error messages. Reading a property from it then fails. A guard fixes the crash:

```typescript
function thinkingCount(u: Usage): number | null {
  return u.output_tokens_details === null
    ? null
    : u.output_tokens_details.thinking_tokens;
}
```

He should also move the measurement to the result message's `usage`, since streamed assistant messages carry only a placeholder. `output_tokens_details` requires TypeScript SDK v0.3.228 or later.